The access posture in the `STACK.md` template of Anthropic's On-Call Kit (anthropics/oncall-kit) opens with the rule "All bindings are read-only, always." A binding is the link between a capability, such as `logs`, and a connected tool. The kit does not support write credentials to monitored systems. Sending a page via the `pager` capability is the only outbound action a binding may carry. One exception is permitted: the opt-in alert-editor extension.